**Q: IT admin here. What controls do I get over Claude across an organization, and can I see activity in our own monitoring?**

Claude's administrative tools are offered for Team and Enterprise plans, according to Anthropic's product overview. Admins on those plans can set access by team, manage spend limits and control tool permissions by department. For monitoring, activity streams to your SIEM (security information and event management system) through OpenTelemetry. These tools sit alongside controls that the overview describes for users: permissions settings that make Claude show its plan and wait for approval once turned on, and access controls under which Claude is designed to work in the folders and tools it is allowed.